An engineering manager at a logistics company has a crowded week ahead. An outage is still open, a new routing system needs its own entry in the alerting tool, one engineer needs a colleague to cover a shift, and nobody is sure who carries the pager after Friday. He wonders whether one integration with Claude covers all four chores.

The PagerDuty connector in the Claude marketplace lists exactly these jobs. According to its listing, users can "Manage incidents, create services, schedule overrides, and track on-call rotations" with their PagerDuty account. The open outage falls under managing incidents, and the entry for the routing system falls under creating a service. Covering the shift matches scheduling an override, while finding out who is next matches tracking the on-call rotation. All four tasks are done with the PagerDuty account that the manager's company already has.